**Getting the right person and accounts into the approval**

Two accounts meet when a customer links your product through Linked billing (beta, Claude Platform OAuth): their account in your product and their Claude account. Display the first beside the button that starts linking. For the second, ask the customer to check which Claude account the approval page shows. Tell them as well who is able to approve at all: a person who holds the Admin or Billing role in their Claude organization.